A game studio runs a desktop playtesting agent on two clouds. After moving to Claude Sonnet 5.5, the Amazon Bedrock deployment keeps working, while the Google Cloud one fails with a 400 on the same tool definition.

Both deployments declare `computer_20251124`, the earlier beta tool for computer use, the feature that lets Claude operate a desktop with screenshots, mouse and keyboard. Claude Sonnet 5.5 accepts only the computer toolset on the Claude API and Google Cloud, where `computer_20251124` returns a 400. Amazon Bedrock still accepts `computer_20251124` for this model, which explains the split. Falling back to `computer_20250124` will not help, because no platform accepts it for Claude Sonnet 5.5.

On Google Cloud the studio should send the GA entry `{"type": "computer_toolset_20260801"}`, with no `name`, display dimensions or beta header, and echo `"toolset_name": "computer"` on each `tool_result`.